**Half a file's contents, and no exception**

*Hi! My streamed `write_file` call to the Claude API produced arguments that end mid-sentence, yet the Python SDK raised nothing. The tool uses eager input streaming. How was I supposed to notice?*

Look at the stop reason. With `eager_input_streaming` set on a tool, the Python SDK's tolerant parser turns a truncated input into a partial object and returns it. The sign of truncation is `stop_reason == "max_tokens"` on the final message, so test it before executing anything:

```python
response = stream.get_final_message()
if response.stop_reason == "max_tokens":
    raise RuntimeError("tool input may be truncated")
```

This test does not cover malformed JSON, which the parser can also return as a silently truncated object. The server no longer validates eagerly streamed input, so validate the parsed arguments as well.